**Say my saved Access Transparency checkpoint covered 40 entries and the log now has 57. What comes back when I ask for a consistency proof, and what do I do with it?**

The consistency proof response for the Access Transparency transparency log (beta) holds two things: the proof and the latest checkpoint, meaning the log's newest signed tree size and root hash. That checkpoint is the one you treat as current for this run.

Check its origin line and its signatures first. Then, since 57 is larger than 40, verify the proof with the RFC 9162 consistency algorithm, going from your saved pair (size 40 and its root hash) to the new pair (size 57 and its root hash). Success shows that the log is an append-only extension of what you saved.